**Scripting an organization-wide plugin setting and printing the outcome**

An admin script in Python has to apply `required` to a plugin across a Claude Enterprise organization and log what was stored. It needs three inputs: whom the change targets, which plugin, and which preference. The object it gets back carries the plugin's ID and the preference for the log line. Using an Enterprise Admin API key with `write:plugins`, the script calls the Plugins API through the SDK's `installation_settings.update()`, passing the target without a keyword.

```python
import anthropic

client = anthropic.Anthropic()

result = client.organization.plugins.installation_settings.update(
    "organization",
    plugin_id="plugin_01Hq3vX8kZcN2mB7pR4tY9wL",
    installation_preference="required",
)

print(result.plugin_id, result.installation_preference)
```